# How to write a `computer_20241022` tool definition

This procedure builds the JSON definition for version `computer_20241022` of the computer use tool in the Claude API beta Messages endpoint, POST `/v1/messages`.

**1. Set the two fixed strings.** The `type` must be `"computer_20241022"` and the `name` must be `"computer"`. The model calls the tool by that name, and the same name appears in `tool_use` blocks.

**2. Give the screen size.** Both `display_width_px` and `display_height_px` are required. They hold the width and height of the display in pixels, and neither may be lower than 1.

**3. Add an X11 display number if you need one.** The `display_number` field is the X11 display number for the display, for example 0 or 1. It can be omitted or set to null, and its minimum is 0. A zero is therefore valid here, although it is not valid for either pixel dimension.

**4. Consider the remaining optional fields.** `defer_loading` and `strict` each take a boolean. `input_examples` takes an array of maps. `cache_control` takes an ephemeral cache control object (`BetaCacheControlEphemeral`) or null. The definitions for `computer_20250124` and the memory tool `memory_20250818` accept these same four fields.

A definition for a display of 1280 by 800 pixels on X11 display 1 looks like this:

```json
{
  "type": "computer_20241022",
  "name": "computer",
  "display_width_px": 1280,
  "display_height_px": 800,
  "display_number": 1
}
```

Removing the `display_number` line still leaves a complete definition. Removing any of the other four lines drops a required field.